Advertisers who want live cost-per-click (CPC) and search volume data for Google keywords while working in Claude, or who need to go through search terms and add negative keywords, can find these tasks among the capabilities claimed in one Claude marketplace listing. Locating wasted spend and checking impression share and Quality Score are named there too. The listing belongs to the Adspirer Search Ads plugin, made by Adspirer.